Each Monday, Renee copies Claude's weekly engineering recap out of her team's Slack channel and pastes it into the company-wide updates channel. She would like to drop that chore.

Claude Tag can do the posting itself. The recap is a routine, a job that Claude runs on a schedule, and standing work like this is visible to the channel. A job posts into the channel it belongs to, or into another public channel you name. Cross-posting has conditions: the target must be a public channel in the same workspace, the job's own channel must also be public, and Claude must have been added to the target channel.

Renee checks that both channels are public, makes sure Claude is in the updates channel, and names that channel as the job's destination. Readers there can tell where the post originated, because Claude labels the message with the channel it came from.